**Q: Does Claude Academy's intro MCP course only show you how to plug in existing servers? I want to write my own, and I assumed it'd be in JavaScript anyway.**

Both assumptions are off. Introduction to Model Context Protocol on Claude Academy teaches you to build MCP servers and MCP clients from scratch, and it does so with the Python SDK. Along the way it covers the three core primitives of the Model Context Protocol (tools, resources, and prompts), which connect Claude to external services. The course runs about 1 hour and consists of 10 lessons and 1 quiz.